**A personal status line disappears under managed policy**

A developer's custom status line or custom file suggestion command can stop working in Claude Code with no warning, even though `statusLine` or `fileSuggestion` is still present in their own settings file. One cause is an organization policy of `"allowManagedHooksOnly": true`, under which only managed settings supply those two keys. Where the organization has defined no `statusLine`, no status line appears. Where it has defined no `fileSuggestion`, the built-in suggestions serve `@` autocomplete.